**Q: I've always relied on my computer's `ANTHROPIC_*` variables flowing into WSL Code sessions in Claude Desktop. Now my base URL doesn't arrive, though numeric values do. Why?**

Claude Desktop v4.29.0 (2026-10-27) changed which `CLAUDE_*`, `ANTHROPIC_*` and `DISABLE_*` variables SSH and WSL sessions take from your computer's environment. Most settings, on/off values and numbers still go through, which explains the numeric values. Most other text, such as a cloud provider's key or base URL, goes only if it is saved under Environment variables. Save the base URL there, along with any provider key the session needs. SSH sessions follow the same rule as WSL sessions.